# Design note: what the Agent Sandbox API version changes in cma-dispatcher

`cma-dispatcher`, which places each CMA session in a Kubernetes Agent Sandbox pod, works against two versions of the Sandbox API: `v1beta1` and `v1alpha1`.

**What varies.** The version determines the field used to suspend and resume a Sandbox.

| Version | Field | Suspended | Running |
|---|---|---|---|
| `v1beta1` | `spec.operatingMode` | `Suspended` | `Running` |
| `v1alpha1` | `spec.replicas` | `0` | `1` |

**How the version is detected.** With `-api-version auto`, the dispatcher looks for two resources, `sandboxes` and `sandboxtemplates`. If the cluster serves them at `v1beta1`, it takes that version. Failing that, it takes `v1alpha1` when both are served there. If neither version offers both, it does not start. Detection happens a single time, at start, so a process that settled on `v1alpha1` must be restarted when the cluster stops serving that version.

**What detection may not decide.** The path, claim or direct, stays with the operator. `auto` needs `-claim-mode`, so that upgrading the cluster cannot change the path.

**What is the same at both versions.** On the direct path, where the dispatcher creates the Sandbox itself, it copies no `volumeClaimTemplates` from the SandboxTemplate at either version, because the GKE add-on's `v1alpha1` template schema stores none. The Sandbox schema does store them, so the dispatcher writes its own `workspace` claim onto each Sandbox. The size comes from `-workspace-claim-size` (10 GiB by default) and the class from `-workspace-storage-class` or the cluster default. A template that defines a `workspace` volume of its own keeps that volume.